**I've been reading the commerce-agents shopping agent and I'm curious: if someone says what they're planning but leaves the details fuzzy, shouldn't it ask a few questions before it shows any products?**

Usually not, according to the `planning-goals` skill in Anthropic's anthropics/commerce-agents repository. Once the request names the goal, Claude is told to frame the plan and fill it in the same turn. It runs the searches, proposes one step per day, person or slot with items attached, and lets the catalog's gaps and substitutions "do a question's work." Choices inside a step, such as how many of one item to get or whether the step is wanted at all, are written on that step as assumptions. They are no reason to hold the items back. An outline without items is reserved for cases where the steps themselves are in doubt.